The same text counts as more tokens on newer Claude models than on models that predate Claude Opus 4.7. A million tokens held about 750k words on those older models and now holds roughly 555k words, or 2.5M Unicode characters. A token estimate made for Claude Opus 4.5 therefore runs low when it is reused on a model such as Claude Opus 5.6. The cause is the current tokenizer, which arrived with Claude Opus 4.7.